An on-call engineer should not be paged twice for one failed vault credential refresh, yet a retried Claude Managed Agents webhook delivers the same `vault_credential.refresh_failed` event again. The handler can recognize the repeat because the retry keeps the identifier of the original: the ID belongs to the event and not to the individual delivery. Storing each handled ID and skipping ones already stored removes the duplicates. The value to store is the payload's top-level `id`, also sent as the `webhook-id` header.